**Q: Productivity metrics in Anthropic's people-report skill: which ones?**

There are three. The people-report skill, part of the human-resources plugin in Anthropic's knowledge-work-plugins repository on GitHub, lists revenue per employee, span of control efficiency, and time to productivity for new hires. Span of control refers to how many people report to a manager, and time to productivity is how long a new hire takes to become productive. Productivity is one of the skill's four key metric categories, next to retention, diversity, and engagement.